A university club organiser has a free evening slot and wants members to try building an AI agent and see straight away whose design works best. Agent Battle, in Anthropic's anthropics/cwc-workshops GitHub repository, is a 45-minute hands-on workshop on Claude Managed Agents that fits this goal. Each participant configures an agent by choosing its model, system prompt, skills and MCP tools. Anthropic's cloud runs that agent, and the agent drives a Minecraft bot on the participant's own machine over MCP.

The player with the most diamonds wins, and the fewest tokens breaks a tie. Only a player's best single run counts. Before advertising the evening, the organiser should know that the README labels it a workshop demo that is not maintained, and that it is not an official Minecraft event.